**Timeline of a math-proof solo session, from loading to final reply**

This sequence follows what the solo skill in Anthropic's math-proof plugin for Claude Code directs Claude to do with one hard mathematics problem. DIR is the run directory.

**On loading.** The skill's frontmatter (the settings at the top of SKILL.md) applies. It sets `disable-model-invocation: true`, disallows WebSearch, WebFetch and AskUserQuestion, and permits only Read, Write, Edit, Glob, Grep, `Bash(mkdir *)`, `Bash(cp *)` and `Bash(cmp *)`.

**Each time something is settled.** Claude writes it to DIR/notes.md before reasoning further. Examples named by the skill are a lemma and its proof, a reduction, a dead end with the reason it fails, and the precise statement currently being attempted. Writing to the notes is not finishing, so work continues after each entry.

**After a message is cut off.** A cut-off message is normally followed by a request to continue. Claude re-reads the notes and picks up from the final entry; the skill forbids starting over.

**When the problem is resolved or taken as far as possible.** Claude writes the complete solution to DIR/proof.md. A referee will read that file in isolation, unable to open the notes or anything else, so every argument the solution relies on must appear there in full. The skill holds that a partial answer is much more useful than none.

**At the end.** Claude sends a brief reply. It states where proof.md is and says either that the file resolves the problem completely or, using proof.md's own words, what remains open.